**Looking for a one-time setup call**

A moving company's quote bot needs Claude to check truck availability on a remote scheduling server protected by OAuth. The developer sketches a startup step that registers the server once, plus an empty box labelled "login".

With the MCP connector on the Messages API (beta), which links Claude to remote Model Context Protocol servers, configuration is per request. Every call carries `mcp_servers` and a matching `mcp_toolset` in `tools`:

```json
"mcp_servers": [
  {
    "type": "url",
    "url": "https://mcp.example.com/sse",
    "name": "example-mcp",
    "authorization_token": "YOUR_TOKEN"
  }
],
"tools": [
  {"type": "mcp_toolset", "mcp_server_name": "example-mcp"}
]
```

The startup step becomes a request builder that adds both blocks each time. The "login" box is the bot's own job: its code gets the OAuth access token, refreshes it, and passes the current value as `authorization_token`.